**Q: I set `max_tokens` on my Messages API request, so the advisor tool can't run up my bill, right?**

No. On the Claude API, the advisor tool (type `advisor_20260301`, in beta under the header `advisor-tool-2026-03-01`) lets your executor model, the one in the top-level `model` field, consult a stronger advisor model mid-generation. The request's top-level `max_tokens` does not bound what that advisor writes, and advisor output is the advisor's largest cost driver. To control it, you need a separate lever. You can ask the advisor for brevity in the user message, which is a soft request, or set `max_tokens` inside the advisor tool definition, which is a hard ceiling for each advisor call.